An omitted `effort` setting on a Claude API request means that the model's own default decides the effort level. That default differs by model. After a model change, a request with no `effort` value can run one level higher or one level lower than before, even though nothing about effort was edited. Defaults also change across releases, so the level that a given model uses is looked up in current documentation or the live Models API.